**Code review: a Bedrock launch script for Claude Code 2.1.273**

A team using Claude Code on Bedrock submitted this wrapper after moving to version 2.1.273 (September 15, 2026). The author asked three questions.

```bash
#!/bin/sh
export CLAUDE_CODE_AUTO_MODE_SERVER=1
claude
```

**Author: Is the export necessary?**

It depends on which classifier auto mode should use. In 2.1.273, auto mode on Bedrock, Vertex and Foundry switched to the local classifier by default, and the change was worded as "for now". The export selects the platform's server-side classifier, so keep the line if that is the intent and delete it if the local default is acceptable. A comment naming the version would help, given that the default was described as provisional.

**Author: `time -p make build` started prompting for permission. Did the script cause that?**

No, the release did. Version 2.1.268 had begun checking Read and Edit deny rules on Bash lines that the permission checker can't analyze, such as `eval` and `env -C`, and commands like `time -p make build` were denied as a result. Version 2.1.273 reverted that change, so those commands prompted again. The team should not count on Read and Edit deny rules being checked on such lines in this version.

**Author: Some of us also set `CLAUDE_CODE_EXTRA_BODY`. If we report the prompt behavior with `/bug`, do those fields go along?**

They do not on 2.1.273. Both `/bug` and `/feedback` were changed to include only model-behavior parameters from the last API request, namely the model, system prompt and tools. Request metadata and `CLAUDE_CODE_EXTRA_BODY` fields were omitted.

**Verdict:** approved once the export carries a comment stating why the server-side classifier was chosen.